**A click produces no data, so can I leave it out and reply only to the calls that return something?**

No. Every `tool_use` block from Claude's browser use tool (`browser_toolset_20260801`) needs its own `tool_result`, and all results for a batch travel together in the next `user` message. Each one carries `toolset_name`. For a successful action, a brief acknowledgment is enough:

```json
{
  "type": "tool_result",
  "tool_use_id": "toolu_01D7FLrfh4GYq7yT1ULFeyMV",
  "toolset_name": "browser",
  "content": "Clicked element ref_3."
}
```

The one-result-per-call rule comes from the computer use tool's batch contract, which browser use shares with two exceptions: the halt text for calls skipped after a failure, and what a successful result's `content` holds.